Someone who works with Claude only through Anthropic's own products has no integration to update and no setting to switch on for the Messages API's anti-distillation check on thinking blocks. A thinking block is an encrypted record of Claude's reasoning, and the check, named preserved thinking, requires it to come back with the context that produced it. The products that take care of these blocks for the user are Claude.ai, Claude Cowork, and Claude Code.